**Q: Half the Claude cURL examples I find use `x-api-key` and half use `Authorization`. Are those for two different kinds of key?**

Both can carry the same Developer API key. A direct HTTP request to the Claude API sends the key in the `Authorization` header after the word `Bearer`, and `x-api-key` is the legacy header that can be used in its place. What matters is that a single request sends only one of them, so don't merge the headers from two examples.

The `Authorization` form is:

```http
POST /v1/messages
Authorization: Bearer YOUR_API_KEY
anthropic-version: 2026-10-21
content-type: application/json
```

To use the legacy header, drop the `Authorization` line and send the key in `x-api-key`.